On a museum's audio-guide app, visitors type a question and watch for the answer to appear. The developer picked a new Claude model because its first token arrived sooner in benchmarks, but testers say the screen now stays blank for longer.

Two different waits are involved. Time to first token (TTFT) measures how long the Claude API takes to produce the first token. First visible output is the moment the user sees something. A model that thinks before its first output gives a later first visible output even with a shorter TTFT, since the thinking comes ahead of the reply.

For this app, she should time the first visible output for each candidate model instead of relying on TTFT. Some models accept a setting that turns off up-front thinking. It helps only where replies would open with a long think and can cost quality, so it needs checking on her eval.